**Moving one project from standalone Claude Design to Claude**

A single-project move turns a standalone Claude Design project into an artifact in Claude. Only the project's owner can do it.

1. Open the project at claude.ai/design.
2. Start the review from the pop-up or from the banner at the top of the project.
3. Read what moves, what will work differently, and what stays behind. A .zip copy is available to download.
4. Confirm, and leave the tab open until the move finishes.
5. Open the project in Claude, where it's now on the Artifacts page.